Karim keeps his team's task board free of extra dependencies. The board renders in Claude as an MCP App, and he wants Claude to add cards to it without bringing in a schema library.

The MCP Apps SDK lets him register app tools, which let Claude change what the open app shows, with JSON Schema that he writes himself. The script of his view, one rendered instance of the app's UI, needs three pieces:

- `app.onlisttools` returns the tool definitions.
- `app.oncalltool` runs each call.
- The `App` constructor receives `{ tools: { listChanged: true } }` as its second argument.

In TypeScript, the constructor looks like this:

```ts
const app = new App(
  { name: "Task board", version: "1.0.0" },
  { tools: { listChanged: true } }
);
```

The handlers don't validate arguments, so Karim's `oncalltool` code has to check them itself before touching the board. App tools aren't available in every organization or conversation.